Handling a Claude API status takes the same class name in Python (`anthropic` package) and TypeScript (properties of `Anthropic`). A 400 raises `BadRequestError`, a 401 `AuthenticationError`, a 403 `PermissionDeniedError`, and a 404 `NotFoundError`. For 409 the SDKs use `ConflictError`, for 413 `ContentTooLargeError`, for 422 `UnprocessableEntityError`, and for 429 `RateLimitError`. On the server side, 504 becomes `GatewayTimeoutError` and 529 becomes `OverloadedError`. To take any 5xx at once, those two and 500 among them, catch `InternalServerError`.